**`generate_message` and `process_user_input`**

`generate_message` and `process_user_input` are the two main methods of `ChatBot`, the class in `chatbot.py` that wraps Anthropic Python SDK interactions in Anthropic's Claude support example. The first calls the API to produce a message, and the second processes each incoming user input, appending turns to `session_state.messages`, the conversation list. `load_dotenv()` runs at module level, before the client is created:

```python
from anthropic import Anthropic
from dotenv import load_dotenv

load_dotenv()


class ChatBot:
    def __init__(self, session_state):
        self.anthropic = Anthropic()
        self.session_state = session_state
```